**Q: So once validation passes, Claude just switches on all the On-Call Kit's scheduled jobs in Slack by itself?**

A: It doesn't; a person installs them by hand. In Anthropic's On-Call Kit (anthropics/oncall-kit) these jobs are called routines, meaning standing tasks that Claude runs in the Slack channel on a schedule or trigger, such as "post the handoff Monday 9am". Phase 4 (Install) first verifies that the channel can actually read the repo. Claude then hands over each routine as a short ready-to-paste message, with the real channel and tool names already filled in. A human pastes those messages into the Slack channel one at a time, starting with the smallest scope.